**Apart from surviving window resizes, why use the browser-use-demo's approach over clicking at pixel positions?**

The README of the `browser-use-demo` quickstart, in Anthropic's `claude-quickstarts` repository, names two more advantages over coordinate-based automation. The first is direct DOM manipulation. Working with the DOM, the page's structure of elements, gives structured visibility into page elements and their properties, which the README says enables precise interactions with dynamic content, hidden elements and complex web applications. The second is web-specific actions: support for navigation, text extraction and form completion is built in. These two sit alongside the reliability advantage of targeting elements through the `ref` parameter, which works across different screen sizes and layouts.